**An enrollment slightly older than the time you asked for**

A request for Claude Academy enrollments changed since `2026-10-08T18:04:10Z` may return a record last changed a little earlier than that moment. This is expected behavior of the Admin API's `GET /v1/organizations/academy/enrollments`, so code should allow for it. Such a "changed since" request sorts with `order_by=updated_at` and supplies a time with its time zone, like the `Z` in that example. The filters that take this starting time are `updated_at[gt]` and `updated_at[gte]`.